**What Claude Tag commands cover**

Claude Tag commands are exact `!` words sent right after `@Claude`, and each one runs a fixed action:

- `!help` shows the command list.
- `!configure` gives the link to a channel's settings page.
- `!restart` replaces a stuck or wrong-context session.
- `!status` checks whether Claude is still working.
- `!mute` and `!unmute` quiet or reopen a thread.
- `!fast` turns fast mode on or off.
- `!feedback` sends feedback.
- `!scheduled` lists a channel's routines.
- `!fork` copies a thread's conversation into a new thread, in the same channel or another one.

Availability can vary by workspace.